**Docker Compose file for the MCP Inspector**

The Compose secret `mcp_inspector_secret_key` delivers the MCP Inspector's encryption key to the container as a file. It is declared at the top level with the host path of the key and attached to the service, where `MCP_INSPECTOR_SECRET_KEY_FILE` names its in-container location. The top-level volume `mcp-inspector-data` persists the Inspector's data, and the port is published on loopback only.

```yaml
services:
  inspector:
    image: ghcr.io/modelcontextprotocol/inspector
    ports: ["127.0.0.1:6274:6274"]
    volumes: ["mcp-inspector-data:/home/node/.mcp-inspector"]
    environment:
      MCP_INSPECTOR_SECRET_KEY_FILE: /run/secrets/mcp_inspector_secret_key
    secrets: [mcp_inspector_secret_key]
secrets:
  mcp_inspector_secret_key:
    file: ${HOME}/.config/mcp-inspector/secret-key
volumes:
  mcp-inspector-data:
```